**`claudeCode.environmentVariables` in the Claude Code VS Code extension**

`claudeCode.environmentVariables` is the VS Code setting that holds the gateway variables for the Claude Code extension. An LLM gateway is a proxy that an organization runs between Claude Code and the model provider. The setting takes an array of objects, each with a `name` and a `value`. Open it with the **Preferences: Open User Settings (JSON)** command and add the base URL and credential:

```json
{
  "claudeCode.environmentVariables": [
    { "name": "ANTHROPIC_BASE_URL", "value": "https://llm-gateway.example.com" },
    { "name": "ANTHROPIC_AUTH_TOKEN", "value": "sk-gateway-key" }
  ]
}
```

After saving, apply the change by running **Developer: Reload Window** from the Command Palette.